`TraceContext{}`, from the OpenTelemetry for Go `propagation` package, is a propagator, which writes trace context into request headers. It serves Claude API tracing in two ways. Code that uses the Anthropic Go SDK registers it. Code that works without the SDK, over raw HTTP or another client, calls its `Inject` method to put the active span's trace context into the request headers.

```go
// With the Anthropic SDK
otel.SetTextMapPropagator(propagation.TraceContext{})

// Without the SDK
propagation.TraceContext{}.Inject(ctx, propagation.HeaderCarrier(req.Header))
```